A CAD administrator at a machinery builder knows that some part files borrow their shape from other files. She wonders what happens to those links when someone starts changing dimensions across a batch of variants.

These links are external references: places where a CAD model references geometry in another document, such as an assembly context or a derived part. According to the design-space-explore skill in Anthropic's Claude for Manufacturing plugin, they can break silently when a parameter change propagates through them.

The skill covers this in its parametric check, the step that runs before variant generation. Named parameters are tested one by one, but external references are checked once, for the model as a whole. The finding is recorded as `external_references_present`, and the skill also tells Claude to warn the engineer about it before generating.